When bumping SDK versions in a Java service that uses Claude Models on Google Cloud (Anthropic managed), two coordinates move together: `com.anthropic:anthropic-java-google-cloud` and `com.anthropic:anthropic-java` should both sit at the latest version, and at the same one. The service's beta client comes from the builder chain below, where the backend selects the platform:

```java
AnthropicOkHttpClient.builder().backend(GoogleCloudBackend.fromEnv()).build()
```

The backend class, `GoogleCloudBackend`, lives in the package `com.anthropic.googlecloud.backends`.